**Quick reference: error payloads for the Claude bash tool**

The bash tool (`bash_20250124`, no beta header required) is a client tool, so the outcome of a command reaches Claude only through what the application sends back. For a failure, whether one command went wrong or the whole session broke, the reply is a `tool_result` block inside a `user` message. Its `content` describes what occurred, and `"is_error": true` marks the call as failed.

| Situation | Example `content` | Work to do before replying |
| --- | --- | --- |
| The command doesn't exist | `bash: nonexistentcommand: command not found` | Capture the message |
| Access is refused | `bash: /root/sensitive-file: Permission denied` | Capture the message |
| The deadline passes | `Error: command did not finish within 30 seconds` | Stop the shell and all that the command started, then restart the session |

The first two messages come from bash. The third is composed by the application, which is the party that enforces the time limit.

Here is the complete message for a missing command:

```json
{
  "role": "user",
  "content": [
    {
      "type": "tool_result",
      "tool_use_id": "toolu_01A09q90qw90lq917835lq9",
      "content": "bash: nonexistentcommand: command not found",
      "is_error": true
    }
  ]
}
```

Only the `content` string differs for the other two rows. In real traffic, `tool_use_id` holds the `id` of the `tool_use` block in which Claude requested the command, and each `tool_use` block receives one `tool_result`.